**Starting a thread from a previously compacted conversation**

Saved history that contains a `compaction` block with a `signature` gets a 400 error when it is sent in a request that includes `thread`. Setting the `compaction` parameter alongside `thread` has the same result, while sending the `compact-2026-09-04` beta header is permitted. The `signature` shows where the block came from, since just one feature adds it. That feature is compaction on demand, which Claude API message threads (beta) don't support.